**`prewarm()` signature and timeout**

`prewarm()`, an alpha function in TypeScript Agent SDK v0.3.282 or later, starts a spare Claude Code process for a session that is chosen afterward.

```typescript
function prewarm(params?: {
  options?: Options;
  initializeTimeoutMs?: number;
}): Promise<SpareProcess>;
```

The promise resolves to a `SpareProcess` once the spare is ready to claim. `options` has the same type that `startup()` takes. `initializeTimeoutMs` is the maximum wait in milliseconds for the spare's initialization and defaults to `60000`. Initialization that doesn't complete in time makes the promise reject with a timeout error.